The run's files, in Anthropic's Clinical Trial Forecast skill, are the materials attached to the task or packed into the skill's `data/` folder. They are laid out in two places. Registry records go under `raw/ctgov/`, while documents such as papers, protocols and regulatory documents go under `sources/docs/` and are listed in `sources/INDEX.tsv`. Every step of the forecast may use these files. A run that has files only uses nothing else.